**Q: I've built plenty of JWT integrations, and our codebase has its own field name for user identifiers. How strict is Zoom Cobrowse about claim names?**

Strict. A Zoom Cobrowse JWT must carry the required claim names exactly as specified. The example given in the Zoom plugin's Cobrowse preflight runbook (anthropics/knowledge-work-plugins on GitHub) is `user_id`, which cannot be replaced by a custom alias. When claim names are wrong, the token is rejected before any session logic runs. Map your internal field to `user_id` when the backend signs the token, and treat claim names as a first check whenever Cobrowse reports an invalid token.